Six engineers share an on-call rotation at a media streaming company. Whenever Lucía's week comes around again, she re-attaches the handoff template in Claude Cowork, retypes which chat channels matter and explains once more what each severity level means on her team.

She can stop repeating that setup by creating a Cowork project from her on-call folder, the folder that holds the files used for the handoff. With the project in place, the handoff template, the channel list and the severity definitions stay attached every rotation. When her next shift ends, she asks Claude Cowork for the handoff brief inside that project, and those materials are already there for it to use.